**Q: `limited` vs `unrestricted` networking for a Managed Agents environment. Which one?**

Prefer `limited`. With it, a Claude Managed Agents environment allows only what you open up, so grant just what the job needs: `allow_package_managers: true` for installs, `allow_mcp_servers: true` (or the server domains in `allowed_hosts`) for MCP servers, and specific sites in `allowed_hosts` for the web tools.

Choose `unrestricted` only when the agent has to reach hosts that you can't list ahead of time. An agent that always calls the same two known sites doesn't qualify, since both fit in `allowed_hosts`.

Whichever you pick, write the `networking` choice into the environment config yourself. Set it explicitly every time instead of relying on the API default.